Settings > Usage gives individual members a view of Auto, the model router in unified Claude that is in beta for Enterprise plan organizations. There, members can see how many of their chats used Auto in the last 30 days and what Auto picked. This view needs Member analytics to be on.